**Q: Our Slack admin is in another time zone. Could she generate the Claude Tag pairing code tonight so I can enter it tomorrow morning?**

That code would be dead by morning. The pairing code that links a Slack workspace to your Claude organization for Claude Tag is single-use and expires 15 minutes after it is generated. Arrange a time when she and the Claude organization's Owner, who does the pairing, are both online.

On the Slack side, a Slack workspace admin installs the app and generates the code. On Enterprise Grid, a Grid org admin also qualifies. The Slack admin and the Owner can be the same person, so if you hold both roles, you can handle both halves yourself.